Running a shell command from inside a Claude Code slash command, with a user-supplied value included, takes a single line in the prompt body. The plugin-dev example `/test-file` shows it:

```markdown
Test execution: !`npm test $1`
```

Here `$1` is the first argument, which `argument-hint: [test-file]` labels, and the frontmatter line `allowed-tools: Bash(npm:*), Bash(jest:*)` lists the permitted Bash commands. The exclamation mark placed before a backticked command is the inline bash execution syntax, one of the topics covered by the command-development skill in anthropics/claude-plugins-official.